**Team snapshot versus 1:1 prep in Common Room's manager-report skill**

The manager-report skill in the Common Room plugin produces two main reports for a sales manager, and they differ in scope, data and output.

| | Team snapshot | 1:1 prep |
| --- | --- | --- |
| Subject | Every rep on the team | One rep |
| History | `actions` by `["rep","week"]` for the last 8 weeks, current partial week included, read before flagging anyone | An 8-week trend, with missing weeks filled with 0 |
| Other data | `contactsResearched`, `recordsActioned`, `tasksMarkedDone`, `tasksDisqualified`, sequence sends, `tasksOpen` today and a week ago, previous-period figures | The rep's snapshot rows, plays from `records` by `["segment"]` over the last 4 weeks, five recent actions |
| Output | One table, then two or three sentences about the team | Numbers beside the previous period, a one-line trend, top plays, recent actions, flags, 2–3 talking points |

Neither report lets Claude score, rank or compare named reps. The snapshot can show team totals and each rep's raw counts, but the rows run alphabetically and are not ordered by any metric.

Coaching flags appear only in 1:1 prep, and their thresholds use the rep's own figures. A rep is dormant after 90+ days without an action and may have left the team. Page views combined with 0 on every metric mean active but not acting. A big drop is a result under half the rep's own average of the previous 4 weeks. Researching but not sending applies when sequence sends fall under a quarter of `contactsResearched`, and disqualifying a lot applies when `tasksDisqualified` exceeds half of `tasksMarkedDone`.